# Decision guide: which permission policy fits this tool?

In Claude Managed Agents (beta), a permission policy controls when an enabled tool runs. Work through these questions for each toolset or tool on an agent.

**Should the agent have the tool at all?** If not, disable it. A policy governs when an enabled tool runs, and disabling is how you remove a tool from the agent entirely.

**Must a person approve every call?** Choose `always_ask`, which makes each call wait for your approval. Avoid `auto` for this case, because it can let a call run with nobody approving it.

**Is it acceptable for calls to run with no check?** That is what `always_allow` does. When the tools come from an MCP server, reserve this policy for a server that you trust.

**Does none of the above apply?** Use `auto`, the recommended choice for most tools. The server determines whether to allow the call, deny it, or ask you. Cost is no reason to avoid it on Anthropic-hosted Claude Managed Agents, where its checks aren't billed.

| Need | Choice |
| --- | --- |
| Remove the tool | Disable it |
| Human approval on each call | `always_ask` |
| No check | `always_allow` |
| Most tools | `auto` |

**Is it a custom tool?** Permission policies cover custom tools too, but your application is the one that runs them. Have your code check the permission outcome of each call before it runs the call.